The interview script that Daniel drafted for warehouse supervisors opens with "would you use something like this?" He doubts the answers will tell him much.

Anthropic's Founder's Playbook calls that kind of generic, open-ended question about the future a rookie founder mistake. It recommends asking about the relevant past instead: "tell me about the last time you dealt with this problem." The aim is to surface what people actually do, as opposed to what they think they would do.

Once his targets are defined, the guide says to use Claude to build the interview framework, with the right questions in the right order. Claude can flag draft questions that lead the respondent, are too broad, or are likely to generate noise instead of signal. It can also help design follow-ups that probe deflections or drill into vague answers to important questions.